# The events of a streamed Messages API reply

When Claude streams a reply through the Claude Platform Messages API, the app receives a sequence of events. Some carry text, and the others describe the reply: where it starts, where it ends, and why Claude stopped. A *content block* is a unit of the reply that holds one kind of content, such as text.

The events follow a fixed order:

1. `message_start` opens the reply, whose content is still empty.
2. `content_block_start` opens a content block.
3. One or more `content_block_delta` events bring a text block's text, a few words at a time.
4. `content_block_stop` closes that block. Any further block begins and ends the same way.
5. One or more `message_delta` events report details about the whole reply, such as the stop reason and the token count.
6. `message_stop` closes the reply.

Python code does not have to sort these events to display a reply. In the Anthropic Python SDK, `stream.text_stream` reads them all and passes along only the text. A single `content_block_delta` can end in the middle of a word, so a piece of text is not guaranteed to be whole words.

The reason Claude stopped writing becomes available after the loop, as the `stop_reason` of the message that `stream.get_final_message()` returns:

```python
import anthropic

client = anthropic.Anthropic()

with client.messages.stream(
    model="claude-opus-5-5",
    max_tokens=1024,
    messages=[{"role": "user", "content": "What does a load balancer do?"}],
) as stream:
    for text in stream.text_stream:
        print(text, end="", flush=True)
    stop_reason = stream.get_final_message().stop_reason
```

Reading this value matters because a stream can finish with no error and still leave the reply incomplete.